Letting the server pass a refused request on to another Claude model depends first on where the application runs. Only two platforms are documented for it: Claude Models on Google Cloud (Anthropic managed) and the Claude API. It is also a beta capability, so C# code using the Anthropic SDK makes the call through the beta messages path and names the beta explicitly. In practice that means setting `Fallbacks` on a `client.Beta.Messages` request together with this line:

```csharp
Betas = ["server-side-fallback-2026-07-01"],
```